**Two ways to compute terminal value: a comparison**

Terminal value is the worth of a company's cash flows after the explicit forecast ends. The dcf-model skill in Anthropic's anthropics/financial-services repository gives Claude two methods for it, one preferred and one alternative.

| | Perpetuity growth (preferred) | Exit multiple (alternative) |
|---|---|---|
| Starting figure | Final year free cash flow (FCF) | Final year EBITDA |
| Formula | Terminal FCF = Final Year FCF × (1 + Terminal Growth Rate); Terminal Value = Terminal FCF / (WACC − Terminal Growth Rate) | Terminal Value = Final Year EBITDA × Exit Multiple |
| Key input | Terminal growth rate | Multiple from industry comparable trading multiples or precedent transaction multiples |
| Range given | 2.0-5.0% across three tiers | Typically 8-15x EBITDA |

Perpetuity growth carries a critical constraint. Terminal growth has to stay below WACC, the weighted average cost of capital, or the value becomes infinite. The skill sorts growth rates into a conservative tier of 2.0-2.5%, which it ties to the GDP growth rate, a moderate tier of 2.5-3.5%, and an aggressive tier of 3.5-5.0% reserved for market leaders. It also says the rate should not exceed the risk-free rate or long-term GDP growth.

The skill then applies a sanity check to the result. Terminal value should make up 50-70% of enterprise value. A share above 75% suggests the model may be over-reliant on terminal assumptions, and a share below 40% is a prompt to check whether those assumptions are too conservative.